**My test call succeeded, but the log line showed up on the host I'm about to retire. Good enough? Claude Enterprise MCP tunnel, two installs.**

Not yet. A request can arrive at either install, so that line says nothing about the one you're keeping. Repeat the tool call until the `mcp-proxy` log of a remaining install shows `request completed` with status `200` or `202`. Point the log command at that remaining install by using its own cluster context, name, and directory. On Docker Compose, from that install's deployment directory and within 2 minutes of the call:

```bash
docker compose logs --since 2m mcp-proxy | grep "request completed"
```

Stop the departing install only after that. The one situation in which you may skip this test is when calls already fail on every install.